**`content_block_start` with type `"tool_use"`**

A `content_block_start` event in a Claude Agent SDK stream announces a new content block. When its `content_block` has `type` equal to `"tool_use"`, a tool call is starting, and the block's `name` field holds the tool name. Python reads it with `content_block.get("name")`, and TypeScript with `event.content_block.name`. Partial messages must be enabled. This Python code goes inside the `query()` loop:

```python
if isinstance(message, StreamEvent):
    event = message.event
    if event.get("type") == "content_block_start":
        content_block = event.get("content_block", {})
        if content_block.get("type") == "tool_use":
            print(f"Starting tool: {content_block.get('name')}")
```

`StreamEvent` is imported from `claude_agent_sdk.types`.